The moment an "allow" shows up on the event stream, a crowdfunding site's client emails the campaign update that its agent drafted. The developer wonders whether seeing the approval means that it took effect.

It doesn't always. In Claude Managed Agents, a `user.tool_confirmation` event with no `processed_at` value is only queued, and the server can still drop it. The TypeScript reference custom tool loop (`@anthropic-ai/sdk` 1.19.0 or later, beta namespace) ignores such an event at the top of its event handler:

```typescript
if (!("id" in event) || seen.has(event.id)) return;
if (event.processed_at) {
  seen.add(event.id);
} else if (event.type === "user.tool_confirmation") {
  return; // queued only
}
```

`seen` is a `Set<string>` of handled event IDs. An ID enters it only once `processed_at` is set, so ignoring the queued confirmation doesn't block the processed one from counting as the decision. The email tool should run only after that.